**Two clusters, side by side: where their migration paths part and rejoin**

A company runs self-hosted Claude Managed Agents on two Google Kubernetes Engine (GKE) clusters. East is on GKE 1.35. West is on 1.36.3-gke.1767000. Both need a new release of the product, and both still use the Agent Sandbox `v1alpha1` API, which must give way to `v1beta1`.

| | East (1.35) | West (1.36.3-gke.1767000) |
| --- | --- | --- |
| Release upgrade | Complete it first. | Upgrade the server chart. |
| Sandbox chart | Move once sure of keeping the new release. | Follow the GKE version's migration path instead of the upgrade guide's `helm upgrade`. |
| Cluster upgrade in the move | Needed: go to 1.36.3-gke.1767000 or a later 1.36 version. | Not needed: GKE already serves both APIs. |

East's cluster upgrade gets GKE to serve `v1alpha1` and `v1beta1` together. It can't be undone, since GKE can't return to 1.35.

Tooling is identical for both. The operator needs cluster administrator rights and either Helm 3 or Helm 4.1.1 or later.

The paths rejoin at the environment switch. From the top directory of the server's release archive, the operator runs three commands for each environment:

```bash
kubectl -n cma delete sandboxwarmpools --all
helm upgrade cma kubernetes/chart --namespace cma -f cma-values.yaml --wait
kubectl -n cma rollout restart deployment
```

The warm pools go first, and the chart upgrade follows. The final command restarts the dispatcher (the component that polls the server for work and gives each session a sandbox pod) along with any egress gateway in that namespace. An environment installed elsewhere substitutes its own namespace, Helm release, values files and `--set` options for the `cma` values shown. On either cluster, the later steps of the move begin only after the chart upgrade succeeds.